**How long should I sleep after a 429 from the Claude Tag API? Is a fixed five seconds fine?**

Skip the fixed delay and use the value the response gives you. The `retry-after` header holds a number of seconds; wait that long, then resend the request.

A `429` from the Claude Tag API, which is in beta for Claude Enterprise organizations, has two possible causes. Your organization may be over one of the Claude Tag API rate limits. Alternatively, on a request that sets up a Slack channel, Slack may have limited the request's channel lookup. The handling is identical in both cases: honor `retry-after`, then send the request again.